Payroll-prep, from Anthropic's small-business plugin, calls flagging anomalies "the core of the skill." Each flag gives the person's name, the date and what specifically looks wrong. Claude checks for missing punches and shifts with no clock-out; overtime above the person's normal pattern, with both numbers; zero hours for someone who normally works; hours well above the schedule; rate changes since the last run; duplicate or overlapping entries; PTO taken beyond the available balance; someone paid last period but missing from this one; and a new person appearing with no hire record.